**Case study: three desktops, three approval policies**

A team builds three agents on the computer toolset, which is in beta in Anthropic's Python and TypeScript SDKs. None runs on a throwaway machine, so each session gets a dedicated container or VM with minimal privileges, no credentials, and no host mounts, and the code calling the Claude API stays outside. Only the applications a task needs are installed. That list of applications then drives each `confirm` callable, the function that approves or refuses a call.

All three start from a policy with a set named `ASK_FIRST`: a person approves the tools in the set, and other tools run unprompted.

*Calculator only.* The team keeps `ASK_FIRST` equal to `KEYBOARD`, the set of `type`, `key`, and `hold_key`. Clicks run without a prompt, which the team accepts here.

*Chat application.* Sending a message is a plain `left_click`, `type`, or `key`. Because `confirm` receives the tool and its input but not the screen, it can't recognize the send button. The team defines `CLICKS` as `left_click`, `right_click`, `middle_click`, `double_click`, `triple_click`, `left_click_drag`, `left_mouse_down`, and `left_mouse_up`, then sets `ASK_FIRST` to `KEYBOARD | CLICKS` in Python. The TypeScript form is `new Set([...KEYBOARD, ...CLICKS])`.

*Terminal.* This task can't be done without one. While a terminal has keyboard focus, `type`, `key`, and `hold_key` run whatever Claude types, and a click can start a program. A person therefore approves both keyboard input and clicks, and the isolation is tightened so a command can't reach beyond the task. Run dialogs and launchers carry the same risk, so the first two desktops have none of them, and no terminal either.